Someone torn between several trips may want to see ratings, costs and tourism links together in one file. A spreadsheet with multiple sheets can provide that, scoring each place in detail on 10+ dimensions, breaking down what it costs, comparing the options visually and linking straight to tourism resources. This is the deliverable that Claude creates in the Claude app when a user asks it to research and compare travel destinations.